Amara, a freelance web developer, has ten minutes before a client demo and wants to hear only about problems that are very likely real. The following week, ahead of a release, she wants the opposite: as wide a search as possible, even if some findings turn out to be nothing.

Claude Code's `/code-review` handles both through an effort level typed after the command, which trades coverage for confidence. At `low`, the review reports the findings it is most confident in, so she sees fewer false positives. From `medium` through `max`, the review broadens coverage.

Before the demo she runs:

```text
/code-review low
```

Ahead of the release she runs:

```text
/code-review high
```

A level typed this way also changes what later `/code-review` runs reuse when no level is given.